A developer at a bike-sharing service verifies every Access Transparency event that Claude Platform's Activity Feed hands him, and all of them pass. He concludes that he has seen every committed event, but his check cannot show that.

His check uses inclusion proofs from the Access Transparency transparency log (beta). An inclusion proof shows that one event is present at its position under a signed checkpoint, so it speaks only for an event he was actually served. It does not, alone, prove that the feed listed every leaf, a leaf being one serialized event in the log. For the full set, the log provides entry bundles, which together contain every leaf. He can read the entry bundles through the Compliance API to get the complete set of committed events directly, then compare that set with what his job collected from the feed.